Anthropic's September threat intelligence report described a compromise that began with one stolen developer token and reached full administrative control of a cloud environment in roughly three hours. Anthropic Cybersecurity Lead Michael Moore cites the case in his December 18, 2026 article "Seven security projects for defenders to start now," right after arguing that what has changed for defenders is how much time they have when something goes wrong.